**Verifying a Claude Tag gateway connection**

Verifying a Claude Tag gateway, the service you run between Claude and internal systems, means asking Claude for a small read through it. Start a new thread in a channel where the connection applies and send something like:

```text
@Claude call GET /list-services on https://gateway.example.com and tell me what it returns.
```

When the gateway logs subjects and decisions, check two things: the token passed every check, and its subject starts with your **Subject prefix**.